**Q: Claude did something odd in the middle of my Cowork task, and it looked suspicious to me. I figure the safety filters would have stopped anything truly bad, so should I wait and see whether it happens again?**

Don't wait. Suspicious behavior in Cowork should be reported immediately, and that holds for users on both Team and Enterprise plans. The filters are not a guarantee: Anthropic has implemented safety measures such as content classifiers and model training, yet the risk of prompt injection attacks in Cowork is non-zero. Since Cowork is agentic and has internet access, monitoring Claude's actions and reporting suspicious ones right away are both part of what users are asked to do.